**What counts as an "agent," exactly? Everyone uses the word differently.**

In the Claude Academy course AI Fluency for Scientists (beta), an agent is an AI that works toward a goal on its own. It operates in a loop: it takes a step, checks what came back, decides what to do next, and repeats until the job is done. Compare that with an ordinary chat, where you direct every step yourself. The course's working example is an agent built in Claude that sends you a weekly report on what is new in your field, running each Monday without you starting it.